After accepting the program terms, a cloud engineer at a sporting goods brand opens the Claude Console, intending to register a storage bucket for the traffic from the vendor-built product description writer that her marketing team uses.

The Console is the wrong place for that traffic. With Enterprise Frontier Safeguards (EFS, in beta) on requests sent through a software vendor, the company should not add cloud resources in the Claude Console for those requests.

The route goes through the vendor, provided that the vendor supports EFS. The company holds its own bucket and key, and it asks the vendor how to set them up. The vendor then connects the bucket and key and turns on EFS in its product. The engineer closes the Console and sends the vendor a request for its setup instructions.